**Code review: a cited-answer request in the Anthropic Python SDK**

A pull request adds document question answering with Claude's citations feature, which attaches supporting passages to the claims in a response.

```python
client = anthropic.Anthropic()

response = client.messages.create(
    model="claude-opus-5-6",
    max_tokens=1024,
    messages=[
        {
            "role": "user",
            "content": [
                {
                    "type": "document",
                    "source": {
                        "type": "text",
                        "media_type": "text/plain",
                        "data": "The grass is green. The sky is blue.",
                    },
                    "title": "My Document",
                    "citations": {"enabled": True},
                },
                {"type": "text", "text": "What color is the grass and sky?"},
            ],
        }
    ],
)
print(response)
```

**Author's note:** I hard-coded `claude-opus-5-6` because I assumed only certain models can cite.

**Reviewer, on the model:** That ID works, but citations don't force it. Any Claude model can return them, so this value can come from our configuration like every other model setting.

**Author's note:** For the integration's description, what do I write about data handling?

**Reviewer, on data handling:** Record three things. First, citations are eligible for zero data retention, abbreviated ZDR, with restrictions applying to the models Anthropic classifies as Covered Models. Keep that qualifier in the text, particularly once the model becomes configurable. Second, the feature is eligible for HIPAA readiness. Third, both eligibility statements are scoped to the `/v1/messages` endpoint. This code is a Messages API call, so that endpoint is the relevant one.

**Reviewer, on wording:** Your draft says "all models support citations, so all models get ZDR without conditions." Those are separate facts. Availability covers every model, while ZDR eligibility carries the Covered Models restriction. Please split the sentence in two.